Owen's website recommends kitchen appliances and refers buyers elsewhere. It has no cart and no order tracking, so he doesn't want an assistant offering either.

Claude Commerce Agents (anthropics/commerce-agents) handles a system that the business lacks entirely with an `enable_*` switch turned off. No cart on a referral surface and no order tracking are the README's own examples. Turning a switch off removes that system's tools, its prompt lines and its grounding rule, and it does so on every path: the Messages API, the Agent SDK and Managed Agents. Owen also parks the flows that need the missing system under `skills/_staged/`.

The merchant config has the same kind of switches for listing edits, inventory, pricing and campaigns, so a back-office deployment can drop whichever of those the business doesn't have.